**Q: Our script registered a customer's EFS bucket last night, and I just noticed it left out the user profile. Is that a quick edit?**

No. With Enterprise Frontier Safeguards (EFS) on Claude Platform, the customer's user profile is what ties a customer-held bucket to that one customer, and you set it only when you connect the bucket. It can't be added later. The omission matters because, without the profile, other customers' data can end up in that bucket. Fix the script so that every call to `POST /v1/organizations/external_storage` for a customer's bucket sets `user_profile_id` to the customer's user profile ID. Someone connecting the bucket in the Claude Console makes the same link by selecting the customer's user profile in the **Connect storage** dialog box.